**Q: What's the Plugins API term for "who gets this plugin"? I've searched for permissions and ACLs for our company-owned Claude plugins and found nothing.**

The Claude Enterprise Plugins API calls these installation settings. They govern who can use an organization-owned plugin, and they have three endpoints:

- `GET /v1/organizations/plugins/{plugin_id}/installation_settings` reads who can use the plugin.
- `POST /v1/organizations/plugins/{plugin_id}/installation_settings/{target}` sets access, either for the whole organization or for one group.
- `DELETE /v1/organizations/plugins/{plugin_id}/installation_settings/{target}` removes a setting of either kind, organization-wide or group-level.

With an Enterprise Admin API key, the read accepts `read:plugins`, while setting and removing accept `write:plugins`.